An IT contractor who supports several small advisory firms keeps an inventory of what each Claude integration exposes. For one client that custodies at Schwab, he needs a count and a quick way to tell which tools belong to that integration.

The Schwab Advisor Services connector for Claude lists 24 tools, and every name begins with the prefix `schwab-as-`. After the prefix, the names fall into three groups. Nine are get tools, such as `schwab-as-get-positions-detail`. Fourteen are list tools, such as `schwab-as-list-accounts`. The remaining one is `schwab-as-diagnostic-ping`. The contractor can record all 24 under the shared prefix and sort them by the word that follows it. He can also note that the connector provides read-only access to information available through Schwab Advisor Center.